The administrator of a tax-exempt nonprofit is signing up for the Claude Team plan and can't find anywhere to declare the organization's status. He hesitates to continue, because he doesn't want to pay tax that the nonprofit doesn't owe.

It isn't currently possible to create a tax-exempt Team plan account while signing up. The exemption is handled afterwards, in this order:

1. Subscribe to the Team plan.
2. Click the message icon in the bottom right of the Claude Help Center to contact Anthropic's Support team.
3. Share the organization's tax-free verification document for review.

After the Billing team reviews the document, Anthropic can manually mark the billing account as exempt and issue a credit note to refund any tax charges. The administrator can therefore finish subscribing first and recover the tax through that credit note.